**So Claude was still busy with my refactor, and I figured I'd line up `/ship` to go next. Claude Code refused. Can't I queue it?**

No. Claude Code's `/ship`, which opens a pull request and keeps working on it, won't begin from a message waiting in the queue, and it tells you so with `/ship can't start from a queued message`. The same limit holds for `/steward`, the command that follows up on an already open pull request, which prints `/steward can't start from a queued message`. Let Claude finish what it's doing, then run the command again.